**What each Anthropic outbound range carries**

Anthropic's outbound ranges, used for requests it sends to your systems, map to kinds of traffic as follows:

- `160.79.104.0/21` or `153.61.216.0/21`: Git hosts, connectors, webhooks, inference hooks, encryption key services, identity federation, OpenTelemetry trace deliveries, and Claude Tag's connected services.
- `160.79.104.0/21` or `153.61.208.0/21`: file downloads.

Each kind can come from either range listed for it, and `160.79.104.0/21` carries a mix. The mapping doesn't include every kind of traffic.